**What does "sticky routing" mean for Claude, and how long does it last?**

The term belongs to server-side fallback, the Messages API beta (`server-side-fallback-2026-07-01`) that reruns a refused request on another model. Once a conversation has fallen back, later requests in that same conversation can go directly to the fallback model for about 1 hour. The purpose is to skip an attempt on the requested model that would probably be declined. Later requests *can* take this route, so check the response's `model` field to learn which model answered a given turn. To continue such a conversation, send the assistant turn back with its `fallback` block intact, and keep both the beta and `fallbacks` on later requests.